A developer building against Zoom's Phone, Team Chat, Mail, Calendar, Rooms, Clips, Whiteboard, Contact Center or AI Companion APIs will not get those endpoints by generating a client from Zoom's published spec files. The same holds for 20+ further modern Zoom APIs. The Zoom plugin for Claude records this gap in its OpenAPI reference (GitHub repository anthropics/knowledge-work-plugins), listing all of them as not covered by Zoom's official, deprecated OpenAPI specs.